**Q: Bit confused. Is "content moderation" with Claude the same topic as protecting Claude from prompt injection?**

They are different tasks, and Anthropic covers them in different places. Content moderation here means screening user-generated content inside your application, such as posts and comments. Anthropic's content moderation guide focuses on that, and the Claude Cookbook recipe at https://platform.claude.com/cookbook/misc-building-moderation-filter shows an example content moderation implementation that uses Claude.

Moderating interactions with Claude itself is the other task. For that, turn to Anthropic's guidance titled "Mitigate jailbreaks and prompt injections". To choose between them, ask what you are moderating: content that users publish in your app, or the exchanges that people have with Claude.